To let Claude Code's macOS sandbox look up a whole family of XPC or Mach services, end the shared prefix with one `*`. All services whose names begin with `com.apple.CoreSimulator.` are covered by this:

```json
{"sandbox": {"network": {"allowMachLookup": ["com.apple.CoreSimulator.*"]}}}
```

A bare `"*"` covers all services. Sandboxed commands can reach outside the sandbox to anything matched, and those services act unconfined. Both patterns are entries in `sandbox.network.allowMachLookup`.